**How was this message captured?**

Each message in a Claude Enterprise local session transcript from the Compliance API says how its content was obtained. Content that the Claude API captured and verified, the usual situation, shows `null`. A record that the endpoint created on its own, such as the stand-in for the system prompt, is a `synthetic_marker`. An assistant message sent by the client as history and unmatched to any captured response is `client_asserted`, with unverified authorship. Content that cannot be returned is `content_unavailable`, with an empty `content` array and a `reason`. All of this is carried in the `provenance` field.